The chair of an architecture review board notices that engineers now arrive with several working prototypes before the meeting is even scheduled. She questions whether her detailed up-front review still matters as much as it did.

Anthropic Deputy CISO Jason Clinton made an argument on this point in his July 21, 2026 article about securing an AI-native software development lifecycle. A project security review (PSR), he writes, was originally designed to catch security issues before the lengthy and expensive coding process. Catching an issue at that stage saved months of re-development.

Clinton argues that the situation has changed, since multiple prototypes of major features can be created in hours. That makes detailed architectural review "a less critical gate." Anthropic kept its PSR and adapted it, connecting the automated application to a knowledge index to capture context without adding an unnecessary speed bump.